On Monday morning a general counsel named Ileana learns that a new AI rule has been published. Her chief executive wants to know where the company now falls short and what has to change. In Anthropic's claude-for-legal repository, the ai-governance-legal plugin handles this with regulation gap analysis:

```
/ai-governance-legal:reg-gap-analysis
```

The command diffs the new AI regulation against the team's posture, meaning it compares the rule with the team's current governance position. It shows two things: what gaps the rule opens and what remediation it forces. The plugin's setup skill, cold-start-interview, describes the typical trigger as "A new AI rule dropped." Ileana still reviews and verifies the result herself, because the plugin's outputs are drafts for attorney review.